Dozens of hard-coded example exchanges sit in a pharmacy-chain store locator, some in a Python service and some in a TypeScript front end. The maintainer hears that message types were reorganized for Claude API version `2026-10-21` and budgets a day to rewrite them.

That day is not needed. `MessageParam` became a union with one type per role, but a literal that names its role still fits. In the Anthropic Python SDK v2, this needs no change, and `MessageParam` and `BetaMessageParam` still work in annotations:

```python
history: list[MessageParam] = [{"role": "user", "content": "Hello"}]
```

In the TypeScript SDK v1, `{ role: "user", content: "Hello, Claude" }` type-checks as it did. The time is better spent on other patterns, such as Python code that calls or subclasses `MessageParam`, which now raises a `TypeError`.